Some services trade a long-lived secret for a session token before any real call is made, the OAuth client-credentials grant being one example. If an agent's client performs that trade from a Claude Managed Agents (beta) sandbox, the token it receives is unredacted there. The recommended pattern is for your own code to do the exchange and then store the resulting token as the vault credential. The reason is that substitution for `environment_variable` credentials works in the outbound direction alone.